**`ClaudeSDKClient` reuse and `resume=session_id`**

`ClaudeSDKClient`, kept open and queried again, gives a Claude Agent SDK (Python) app an in-memory multi-turn conversation with no history re-sending; it ends when the process does. `resume=session_id` on `ClaudeAgentOptions` continues a disk-backed conversation after a restart. The ID comes from `ResultMessage.session_id`. The transcript is stored on the local filesystem, so it is durable across restarts but not across machines.

```python
from dataclasses import replace

async with ClaudeSDKClient(options=options) as client:
    await client.query("Lunch with Acme, $47")
    turn1 = [m async for m in client.receive_response()]
session_id = turn1[-1].session_id

resume_opts = replace(options, resume=session_id)
async with ClaudeSDKClient(options=resume_opts) as client:
    await client.query("What about $90?")
    turn2 = [m async for m in client.receive_response()]
```